**A mod approved a call, but Claude Code still denied it**

Approval from a Claude Code mod doesn't guarantee that a call runs. The built-in guard checks a call that a mod approved, and if the guard itself fails during that check, it refuses the call. To recognize this case, look at the denial reason that Claude reads for the call, which contains:

```
the rules and hooks in your settings could not be checked for this call, so it is refused
```